An operations manager at a food bank wrote the organization's rules for using AI, and now staff stop by his desk to ask whether they may hook up a tool or hand over supporter records. He wants those answers to come from the rules he wrote, not from someone's general impression.

The Claude Academy tutorial "Claude for nonprofits in action: AI policy" shows a pattern that matches his aim. A development associate asks Claude about connecting tools and about sharing donor information. Claude responds by checking her organization's own AI use policy, meaning the rules that the nonprofit has set for working with AI, and telling her what that policy says. The answer she receives is the content of her own organization's policy. He can point his fundraising colleagues to the tutorial as an example of putting such questions to Claude.